`Source path does not exist: <path>` is the error that `claude plugin install` gives in Claude Code when a marketplace entry's relative `source` points to a directory that isn't there. The `source` field in `marketplace.json` says where to fetch the plugin, and `<path>` is the absolute location that Claude Code checked. Such an entry passes `claude plugin validate`, so the error appears only at install.